A company sells a hosted coding assistant to many software shops, and its own engineers also call the Claude API under the same organization. It keeps a customer column in its own logs, but what it wants is for Anthropic to distinguish one shop's requests from the rest.

User profiles on the Claude API fit this need. They let Anthropic tell each end customer's traffic apart from the organization's own usage and from the traffic of its other end customers. An end customer is a customer who uses Claude through the company's product, such as each of these shops.

The company creates a user profile for each shop, receives an ID from Anthropic, and sends that ID with every request made for the shop. If Anthropic applies a restriction or a ban, it can then fall on one user profile instead of the whole organization.